# Decision guide: repair what exists, or create something new?

Starting over is the right fix for some failures in customer-owned storage and the wrong one for others. Customer-owned storage is a bucket of your own that a Claude Platform workspace uses with Enterprise Frontier Safeguards (beta). This guide covers four cases met through the Admin API.

**The default key changed on a Google Cloud Storage bucket: repair.** Apply the setup again from the same folder with the same values, and check that the plan destroys nothing. Then resend the attach request. Leave the other key enabled, since objects written under it remain encrypted with it.

**That Google Cloud Storage key can't be set back, or you want a different key: ask first.** Contact your Anthropic account team. That conversation comes before you register a new bucket under a new name and apply a new setup file from a new empty folder.

**The default key changed on an Amazon S3 setup with fixed role names: create new.** With roles named like `anthropic-efs-ingest`, don't register the same bucket again. Build a new bucket with the setup file. Anthropic's CloudFormation template and Terraform file configure the IAM roles for a single key and offer no supported way to use another.

**A workspace create request returned `workspace_created_incomplete`: usually repair.** The workspace exists already, so sending the create again leaves you with two. Do what the response's message says, which is usually to update the workspace named in `error.details.workspace_id`. One exception applies: if your organization has Legacy Zero Data Retention (ZDR) and the message says to update, archive that workspace and create a new one instead.